`stop_reason: "server_timeout"` is the value a Claude API response carries when Resumable Messages is enabled and the request reaches the server's time limit. The response has HTTP status 200, and it takes the place of the `timeout_error` that the request would otherwise end in. Resumable Messages is in beta and has to be enabled, and some exceptions to this behavior exist.